`BUILD_PLAN_TEMPLATE.md` in the archived anthropics/riv2025-long-horizon-coding-agent-demo repository tells new projects to use a monorepo, a single repository holding all layers, with four directories:

```
shared/    - Shared types/schemas (source of truth for API contract)
frontend/  - Client application
backend/   - Server-side handlers
infrastructure/  - IaC definitions (CDK, Terraform, etc.)
```

IaC stands for infrastructure as code. The `shared/` directory is singled out as the source of truth for the API contract, since it holds the types and schemas that the frontend and backend both use.